Does the program need to adjust its Claude API client in code, for instance by supplying the API key itself? If it does, the beta Anthropic Rust SDK has a builder for the job:

```rust
let client = ClientBuilder::from_env()
    .api_key("my-anthropic-api-key")
    .build()?;
```

When nothing has to be set in code, the builder step can be skipped, since `Client::from_env()?` yields the client in one call. The choice comes down to `ClientBuilder` for configuration or `Client` for the short path.